**Where the browser use tool's traffic and content go**

The browser use tool (`browser_toolset_20260801`) has Claude operate a browser that runs in the developer's environment. As a result, the sites Claude visits see the network identity of the executor, the application code that carries out the calls. Page content reaches the Claude API only as the tool results that the application returns. Before enabling browser use in a product, developers should inform end users of the relevant risks and obtain their consent.